Jonas maintains a public GitHub repository for a command-line tool. A listed bot's pull request failed a check an hour after it opened, yet Claude stayed out of it. The failing workflow runs on the `workflow_run` event.

In a public repository, PR Steward, a Claude Code feature, looks at where the failed check's run came from. It doesn't start by itself on a bot's pull request when someone without write access may have started that run, or when it couldn't read the run's origin. Examples include:

- A workflow that runs on the `pull_request_target` event.
- A workflow that runs on the `workflow_run` event.
- A run that `github-actions[bot]` started.

Jonas's workflow matches the second example. To start PR Steward on the pull request, he comments `@claude steward` from his account with write access.